**Q: My calendar is stuffed with team standups and one-on-ones. Am I right that the Common Room weekly briefing skips those and sticks to outside calls?**

Yes, that is what the instructions say. The weekly-brief command in the partner-built Common Room plugin, in Anthropic's knowledge-work-plugins repository, tells Claude to use the calendar connector, written `~~calendar` in the command file, to retrieve all external customer-facing meetings in the date range. That range is the next 7 days unless you specify another. The wording on what to exclude is: "Filter out internal meetings — focus on calls with customers, prospects, or partners." Internal standups and one-on-ones with colleagues are therefore meant to be left out, while a call with a prospect or a partner belongs in the briefing along with your customer meetings.